Read-only entries are Claude Tag domain entries (a Bundle's host allow or block rules) that the Claude Tag API can't update or delete. They can show up when you list a Bundle's entries. That list isn't limited to what was created through the API, since it also returns entries added in claude.ai. The API is in beta, and access is confined to Claude Enterprise organizations.